Tool call frames, the Inference hooks requests that list Claude's tool calls for an AI security server (Claude Enterprise only), aren't a guaranteed complete record. Some calls might be left out, and when a response contains only such calls, no frame is sent for it. Another case produces additional frames: code that Claude runs in the code execution tool can make tool calls, and Anthropic sends those in separate tool call frames before they run.